The `ref` of a Claude Code plugin marketplace accepts the full ID of any commit on a branch or tag, starting with Claude Code 2.1.325. This carries a compatibility warning. Clients before 2.1.325 can't clone such a pin, so a marketplace pinned to a commit this way stops loading on those older clients.